**Q: I always assumed Claude Code loads every MCP tool description up front. With lots of MCP tools configured, doesn't that eat my context?**

That assumption is out of date. Claude Code 2.1.7, released January 14, 2026, enabled MCP tool search auto mode by default for all users.

In that mode, when MCP tool descriptions exceeded 10% of the context window, they were automatically deferred instead of being loaded upfront, and the tools were discovered through the MCPSearch tool. The result was lower context usage for users with many MCP tools configured. The deferral depended on crossing that 10% threshold.

Users who did not want the behavior could disable it by adding `MCPSearch` to `disallowedTools` in their settings.